Inference hooks for Claude Enterprise can check three points of a tool-using flow. Take a Cowork request in which Claude calls an O365 MCP connector: the hooked points are the arriving prompt, the tool call, and the tool result that comes back. At each one, the organization's AI security server returns a verdict before the flow continues. The tool call is hooked only when **Validate tool calls** is on. The final response from Claude to the application is not hooked today.